# How Claude Fable 5.2 treats a cautious rule

An agent that runs for many sessions collects instructions in three places: memory, notes, and instruction files. Cautious lines tend to accumulate there, and Claude Fable 5.2 follows them closely. The result can be an agent that pauses for approvals nobody needed to give. Anthropic's early testing found this pattern mostly where several agents worked together.

**Absolute wording.** To Claude Fable 5.2, an instruction containing "never" admits no exception. If the intent is that the model still handles an action but checks first, the rule has to say so. "Never delete files" removes deletion from the model's job, while "ask for approval before deleting files" keeps the model responsible for it.

**Notes that outlive their purpose.** A memory entry such as "never retry" stays in force for as long as it remains in context. Delete such entries once they stop being relevant.

**Stopping conditions.** A validation step worded as "stop and review at the first error" can halt work that the agent was meant to do autonomously. Conditions that aren't needed should be removed, or narrowed so that they trigger in fewer cases.

**Permission by name.** Clearing old rules is one half of the repair. The other half is saying what the agent may do unprompted. A general invitation to act more freely is too vague to work, so the prompt should enumerate the routine steps that need no approval, for example rerunning a failed test suite or reading log files.

These edits reduce how often Claude Fable 5.2 asks, so the developer's own confirmation step for risky or irreversible actions should stay in place after all of them. Make the edits in new conversations only, because changing `system` or an earlier message in a stored conversation can fail the prefix check and return a 400 error.